One small prompt edit appears to triple the score of a greeting-card verse writer built on Claude. The developer is already drafting the announcement when he notices that each case ran three reps.

A script that adds up rep scores where the baseline averaged them would produce just such a jump. Mean-versus-sum and similar aggregation mixups create spectacular phantom results, and they look exactly like a breakthrough until someone checks them by hand.

The working rule in the `/claude-api hillclimb` workflow, which improves an app in rounds against a fixed eval, is that a too-good-to-be-true number is a measurement bug until a manual cross-check says otherwise. The developer holds the announcement, takes the per-instance values from `results.jsonl`, and recomputes the figure himself. The result counts as real only if that cross-check confirms it.